`limit=20` in the Python SDK call below sets a page size of 20 for the Spend Limits API's effective limits list. It does not stop the loop after 20 Claude Enterprise members:

```python
client = anthropic.Anthropic()

effective_limits = client.beta.organization.spend_limits.effective.list(limit=20)

for effective_limit in effective_limits:
    print(effective_limit.period_to_date_spend)
```

As the loop consumes results from this beta-namespace method, the SDK requests additional pages. The `ant` CLI pages through results in the same automatic way.